**Q: I work on an online shop, so I'm curious. My impression was that back in 2023 a Claude chat assistant on Amazon Bedrock was pitched only for checking what's in stock. Was that the limit?**

That was not the limit Anthropic described. When it announced Claude's general availability on Amazon Bedrock on September 28, 2023, Anthropic used e-commerce to illustrate Agents for Amazon Bedrock, a feature then in preview that could orchestrate and perform API calls using AWS Lambda functions. In the example, an e-commerce app's chat assistant built with Claude can go beyond just querying product inventory. It can help customers update their orders, make exchanges, and look up relevant user manuals.